**Multi-agent container pattern (Claude Agent SDK hosting)**

The multi-agent container pattern runs multiple Claude Agent SDK subprocesses inside one container. It is best for agents that must collaborate closely, for example multi-agent simulations where the agents interact with each other in a shared environment. Two precautions apply. Give each agent its own working directory so the agents do not overwrite each other's files, and isolate settings loading so that per-agent `CLAUDE.md` memory files do not leak across agents.